**We're about to run our first smart report on Claude Enterprise. If someone on the team used Claude to talk through a health problem, will I end up reading a recap of that chat?**

You won't. A smart report analyzes a sample of a team's Claude transcripts, and clicking a workstream (a group of related sessions) normally opens sessions that each carry a one-paragraph summary. Sessions that Claude identifies as involving restricted topics are handled differently: they are used only for aggregate analysis, and the report doesn't show a session summary for them. Physical or mental health is a restricted topic, as are areas like union activity and personal life.

The guardrail is always on and can't be turned off. For personal conversations, the report also leaves out individual sessions and names.